**Conventions in the commerce-agents CLAUDE.md**

The "Conventions" list in the CLAUDE.md of anthropics/commerce-agents fixes the toolchain: Python 3.11+, `ruff` (configured by the root `ruff.toml`), `pytest` (root `pytest.ini`), type hints and `pydantic` schemas. Web apps are built with Next.js and TypeScript. The list also governs descriptive text. Skill descriptions name the request class, without sample utterances. Tool descriptions say when the tool applies, and examples stay schematic.